**Q: Can a subagent skip CLAUDE.md? I define mine in the `agents` option of the TypeScript Claude Agent SDK and the project instructions are irrelevant to it.**

Yes, from version 0.3.271. That release of the TypeScript Claude Agent SDK added an optional `omitClaudeMd` field to `AgentDefinition`, the type for entries in the `agents` option. It lets a subagent run without user, project and local CLAUDE.md files.

It does not remove everything. Managed policy files still load, so `omitClaudeMd` isn't a way to get around them.

Check one other thing when you upgrade to this version: 0.3.271 also removed `persistent` from the `MonitorInput` tool type, so remove any reference to that field from your TypeScript code.